A statement that the starting CAD model was left untouched is allowed only after its version number has actually been read back at step 7. Claude is also told to disclose, whenever a run relies on them, that three calls (opening the model, saving it as new, and the untouched check) have never been run through the connector in the plugin's repository. That gap applies to both callers, `design-space-explore` and path B of `rfq-to-quote`, according to `adapt-prior-model.md` in Claude for Manufacturing.